Showing text live and still getting the stop reason and usage afterward requires both the events and the final `Message` from a Claude API stream. The C# SDK handles this by collecting events during the read. The stream is iterated through `CollectAsync`, the result is fetched with `Message()` once the loop finishes, and the object doing the collecting is a `MessageContentAggregator`.

```csharp
var aggregator = new MessageContentAggregator();
await foreach (RawMessageStreamEvent streamEvent in client.Messages.CreateStreaming(parameters).CollectAsync(aggregator))
{
    if (streamEvent.TryPickContentBlockDelta(out var delta) &&
        delta.Delta.TryPickText(out var text))
    {
        Console.Write(text.Text);
    }
}
Message message = aggregator.Message();
```